To see the whole result of a fix run on a single page, a user of the Claude Security plugin for Claude Code needs to know which findings got patches, which did not and why, what the reviewers set aside and how to apply the fixes. Patched findings are marked as panel-verified and carry a coverage caveat if `untested` is true. Unpatched ones show either their attempt count or that the finding was not confirmed. That overview is the index file `PATCHES.md`.